**Getting a GPU-animated background on screen when a session starts**

Two hooks put an animated background behind the conversation in the Desktop app's Code tab (Claude Code v2.1.326 or later). First, the Claude Code mod announces a scene, a backdrop name it picks, as the session begins. Second, it draws that scene and passes on any backdrop belonging to another mod, since the drawing hook sees them all. The announcement is `$.theme.set` in `session.start`, and the drawing is `ui.render` filtered to `Backdrop`, returning a `Shader` around one `Svg`.

```javascript
const STILL =
  '<svg xmlns="http://www.w3.org/2000/svg"' +
  ' viewBox="0 0 1 1" preserveAspectRatio="none">' +
  '<rect width="1" height="1" fill="#1a3a9c"/>' +
  '</svg>'

let warm = 0

export function register(on) {
  on('session.start', async ($, e, next) => {
    await $.theme.set({ backdrop: { scene: 'glow' }, overrideColorScheme: 'dark' })
    return next(e)
  })

  on('ui.render', { component: 'Backdrop' }, async ($, e, next) => {
    if (e.props.plugin !== $.plugin.name || e.props.scene !== 'glow') return next(e)
    const { Shader, Svg } = $.ui.resolve(e)
    return Shader({
      module: './glow.ts',
      values: { warm },
      children: [Svg({ source: STILL, alt: 'A dark blue background' })],
    })
  })
}
```